Evenings at the senior meals program often end with Rosa searching the web for anyone who might fund a second delivery route. She can't tell which opportunities are still open.

The `/funder-and-grant-research` skill in Claude for Nonprofits, used in Claude Cowork, does this research as a first pass. Claude reviews Rosa's documents before asking her any questions. It then finds foundations, companies, agencies and individual donors that give to causes like hers. It also finds open grants that the program can apply for, citing each funder's website for the eligibility requirements and the deadline. Where Claude can't confirm a deadline or a grant amount, it says so. Rosa should still confirm each deadline on the funder's website before planning around it, because deadlines and priorities change.